**Okay, walk me through the very beginning. With the enterprise identity option for MCP, what happens when a user first opens the client and signs in?**

In SEP-990, the Model Context Protocol (MCP) proposal created on 2025-06-04, the user starts by logging in to the MCP client through the enterprise identity provider (IdP). The client redirects the browser to the IdP, and the user logs in there. The IdP hands an authorization code to the browser, which passes it to the client. Next, the client sends the IdP a token request containing that code and gets an ID Token back.

At that point the user is logged in to the MCP client, and the client stores the ID Token for the later exchange. SEP-990 is a Final, historical record; consult the current MCP specification and changelog for requirements.